**We're upgrading to Claude Sonnet 5.6 and a teammate says our "starter text" trick has to go. Where do I begin?**

*I'm fairly new here. The code appends half a sentence as Claude's turn so that Claude finishes it.*

That trick is called a prefill: an `assistant` message placed last in `messages`. Only Claude 4.5 and earlier models accept it, and Claude Sonnet 5.6 returns a 400 error. First, make `messages` end with a `user` message. Then ask what the starter text was achieving:

* **JSON that follows a schema:** use structured outputs.
* **Some other format:** describe it in the system prompt, the request's `system` field.
* **No preamble:** ask in the system prompt for a direct answer.

A system prompt instruction doesn't guarantee how the response starts, so check the text in code. `assistant` messages earlier in the conversation aren't prefills and can stay.